A user profile ID sent to Amazon Bedrock or Claude Models on Google Cloud (Google managed) should meet two conditions. It must belong to a user profile you created for an end customer, and the Claude request must come from an AWS account or Google Cloud project you linked to the organization that creates your user profiles. Meeting both is up to you, because a successful response on these platforms doesn't confirm that the ID matches one of your profiles.